A `limited` cloud sandbox in Claude Managed Agents (beta, header `managed-agents-2026-04-01`) restricts certain Claude API calls that code makes from inside it. Those calls fail, and the error that comes back depends on who owns the key: the session's organization or another organization. Anthropic publishes tables of the failing calls with an error for each case, but these tables are not exhaustive. The API rejects some calls that no table row names.